`skills` and `mcp_servers` are arrays on the Managed Agents agent object returned by the Claude API's `POST /v1/agents` (beta, `anthropic-beta: managed-agents-2026-04-01`). Each `skills` entry is a resolved skill with a `skill_id` and a string `version`, where `type: "anthropic"` marks an Anthropic-managed skill and `type: "custom"` marks a user-created one. Each `mcp_servers` entry has `type: "url"`, `name` and `url`.

```json
{
  "skills": [{"type": "custom", "skill_id": "<skill id>", "version": "<version>"}],
  "mcp_servers": [{"type": "url", "name": "<server name>", "url": "<server URL>"}]
}
```